"Let's try one more model and effort combination, just in case" is a suggestion to decline once an eval-driven Claude cost-reduction search has finished its model×effort walk. By then the walk has named its incumbent, the model and effort setting that no untested combination is projected to undercut on cost. Extra reassurance probes are ruled out. A team that needs a measurement the walk itself would not produce has a single sanctioned means of paying for it, which is the declared quality-reference cell.